**Respond automatically** is a Claude Tag setting on a Slack channel, on by default. It works the same while a guest is present under **Channel only**, a value of **How should Claude work in channels with guests** that takes effect on the **New** Claude Tag version. While it's on, workspace members' messages that don't mention Claude still reach it, and Claude may reply to some on its own. A guest's messages that don't mention Claude, outside threads Claude is part of, arrive only as context, not as requests. With the setting off, Claude replies only to @-mentions and in threads it's already part of.